**Q: "Invalid `signature` in `thinking` block" from Claude Fable 5.2. Transient glitch?**

No, and sending the same request body again won't clear it. The full text begins:

```text
messages.5.content.0: Invalid `signature` in `thinking` block. The block is bound to a different conversation.
```

This 400 error reports a failed prefix check: `system`, `tools` or earlier messages changed mid-conversation, so the thinking that followed the change is invalid when you send it back. The message names two exits. You can remove the block from the request, or you can set `thinking.block_binding.prefix_mismatch_behavior` to `"drop_block"`. That setting works only with `thinking-binding-controls-2026-08-01` in the `anthropic-beta` header. Use it as a stopgap while you fix the edit, because dropping blocks can raise output tokens.